The head of a university library's digital services has upgraded the catalog's search twice, and the satisfaction survey hasn't moved. Her dean wants to know why better technology didn't produce happier users.

An observation from Kay Zhu, co-founder and CTO of Genspark, offers a possible explanation. In Anthropic's customer story about the company, Zhu noted that search satisfaction in the field has hovered around 80% for a decade, no matter how much better the underlying systems get. His reason is that users adapt: as the system handles more, they ask harder questions, so the satisfaction rate stays flat.

Genspark, which began as an AI search product in mid-2024, was seeing the same pattern. The librarian can pass this to her dean as Zhu's account of the search field, and check whether her own users' questions grew harder after each upgrade.